Requests to your MCP servers can still fail shortly after you respond to a leak on a Claude Enterprise MCP tunnel, because someone else may be taking them over connections that have not yet closed. Reading their contents is not possible for that person with nothing but the copied credential. This remaining exposure comes from a revoked connect token, and it lasts until the token's open connections end.